A progress update, meaning a short note between tool calls, is something an app can request from Claude but cannot count on. With `claude-opus-5-5` on the Messages API (`thinking.display: "updates"`, beta `thinking-display-updates-2026-08-18`), Claude can skip an update or write a short remark as a text block, and the app must handle both cases. This argument to `client.beta.messages.create` in the Python SDK asks for a note before each call:

```python
system="Before each tool call, say what you found and what comes next.",
```